**`Ctrl+R` in Claude Code's classic renderer**

`Ctrl+R` starts an inline reverse history search in Claude Code's classic renderer, the display used outside fullscreen rendering. You type a query to look for in previous commands, and the current match appears in the prompt input. Each further press of `Ctrl+R` cycles to an older match. The inline search always searches prompts from all projects.